The **Shadow mode** option in the Inference hooks **Mode** dropdown (Claude Enterprise) can't be limited to files. Select it to try rules for the beta file checks, and denies on prompts and tool calls stop blocking too. The alternative is to remain in your current **Mode** and have the AI security server answer `allow` to each file frame (the message sent for a checked file) while logging its would-be verdict. The cost: failed file frames then count toward the circuit breaker, and prompt checks also stop if it trips.